Shortened session length settings can differ between Claude organizations, and a user may belong to several of them. In that case the shortest duration is applied. A single session is used across all of the user's organizations, so the most restrictive setting takes precedence. For example, a member of Organization A (7-day limit) and Organization B (28-day limit) has sessions that expire after seven days.